An operations lead at a payments startup recalls an unusually busy week and wants a plain overview of everything that went through the books, including anything nobody has labeled yet. For a TRES Finance Transaction Ledger report (BASIC_RAW_TRANSACTIONS), the tres-report-analyzer skill in the TRES Finance plugin for Claude Code supplies a checklist for the raw_data tab. The playbook has Claude look at transaction volume by day or week in order to spot unusual spikes, and count and list any unclassified transactions. It also calls for the total transaction count and date range, a classification breakdown (trade, transfer, fee, deposit, withdrawal, etc.), the top 5 transactions by fiat value, and a count of internal versus external transactions.